Two repositories hold the software for a chain of climbing gyms: one for the booking screens and one for the server behind them. The developer has been starting a separate agent run for each and copying notes between the runs by hand.

Claude Managed Agents, which is in beta, removes that workaround, because one session can mount more than one GitHub repository. Mounting means cloning a repository into the session's sandbox. When creating the session, the developer puts one `github_repository` entry per repository into the `resources` array. The C# and Go SDKs spell the array `Resources`. With two entries in the array, the booking screens and the server both end up in one sandbox, where the agent can read them side by side. GitHub access requires the beta header `managed-agents-2026-04-01`.